**Protecting a pending wakeup from restarts**

Restarting or shutting down a session could make a scheduled wakeup vanish without notice. To avoid that, Claude Code's October 5, 2026 release, version 2.1.290, kept such sessions running during updates and under low memory; this covered background sessions waiting on `/loop`. A different rule applied when the scheduled task no longer existed: the background session went to Completed roughly 20 seconds afterward and became eligible for an update or shutdown while idle.